**When a call blocked by a `PreToolUse` hook can still run in Claude Code**

A block from a `PreToolUse` hook, which Claude Code runs ahead of each matching tool call, can be overridden in one setup. Three things must be true together: no managed settings on the machine, no `managed-mcp.json` file, and no Team or Enterprise plan `/login` credentials in use by the session. Merely having that login stored doesn't count as using it if the session authenticates with an API key or a long-lived `CLAUDE_CODE_OAUTH_TOKEN`. What can override the block is a mod. Plan mode narrows its approval to read-only calls, so file edits aren't covered.